`ANTHROPIC_AUTH_TOKEN` is one of two variables that can hold a model gateway's credential when a self-hosted Claude Managed Agents server keeps the default `anthropic` provider. If you use it, remove `ANTHROPIC_API_KEY` in the same change, because otherwise the server sends that key to the gateway in place of the token. On Docker Compose, the key is in `.env`. On Kubernetes, it is in the `cma-server-upstream` Secret, which has another name when the server values file has `earlierNames: true`.